A school administrator, Dan, asks Claude about his to-do list for the first time and would prefer something visual to look at rather than raw text. He wants to know whether he has to fetch a file himself.

He does not. The productivity plugin from anthropics/knowledge-work-plugins has a visual dashboard for managing tasks and memory, and its task-management skill gives Claude steps for the first interaction with tasks. Claude checks whether `dashboard.html` exists in the current working directory. If it is missing, Claude copies it there from this path:

```
${CLAUDE_PLUGIN_ROOT}/skills/dashboard.html
```

The skill then has Claude inform the user with these words: "I've added the dashboard. Run `/productivity:start` to set up the full system." For Dan, the remaining step is to run `/productivity:start`, which the message names as the way to set up the full system.